**Worked example: a candidate review with the Teamtailor plugin for Claude**

The Claude marketplace listing for the Teamtailor plugin gives five typical requests. Read in order, they trace a recruiter's path from a broad view of hiring to a single change on one candidate.

1. The recruiter starts with open jobs: "Which jobs are actively hiring right now?"
2. One role comes into focus next: "Show the hiring pipeline for the Backend Engineer role". The plugin shows how candidates move through each recruitment pipeline stage.
3. A narrower request follows: "Summarize the candidates in the interview stage". The quick summaries that the plugin offers cover a candidate's profile, application and activity history.
4. To check on new arrivals, the recruiter asks: "Who applied this week?"
5. The last request changes data instead of reading it: "Move Anna to the next stage and tag her as top-candidate".

That fifth request combines two of the plugin's actions, moving an application between stages and adding a tag. Setting custom fields and managing todos are also among the actions that it supports.

For candidate work of this kind, the plugin's listed tools include `list_candidates`, `get_candidate` and `create_candidate` for candidate records, and `list_applications` and `get_application` for applications. The list also has `add_candidate_to_job`, `add_tag`, and the two comment tools, `add_candidate_comment` and `list_comments`.